Who has to be on the call? A real-estate photography company is scheduling an hour to connect its own Google Cloud key to Claude. It captions photos through the API, and its staff also use Claude Enterprise.

The answer for customer-managed encryption keys (CMEK) with Google Cloud KMS depends on the product.

On Claude Platform, the setup needs an Organization Admin. It also needs a workspace that retains data. A new workspace is the better choice, because data that already exists stays under Anthropic's key, so the long-running captioning workspace is less suitable than a fresh one.

On Claude Enterprise, the required role is Owner or Primary Owner. That person should arrive knowing which features turn off or change once CMEK is in use. The company therefore invites an Organization Admin for the captioning side and an Owner or Primary Owner for the staff side.